Agents doing real work can be stopped by testing that is aimed at a different agent. In a Keycloak realm for a self-hosted Claude Managed Agents deployment, a temporary edit to the executor's claim name, to the **Custom audience mapping**, or to the MCP server's URL in the scope mappers can halt any agent. Post-upgrade tests therefore belong in a stretch with no agent working. Only one test change lacks this effect, and it is the removal of a role from the test agent's user.